Picture a service that copies an end customer's identifier from the wrong database column and attaches it to its Claude requests. If the value isn't malformed, Claude may answer normally even though no profile of yours has that value. This can happen on two platforms: Claude Models on Google Cloud (Google managed) and Amazon Bedrock. The identifier in question is the user profile ID, which attributes a request to an end customer, and on these platforms a successful call leaves open whether it is one of your own.